**Q: A teammate told me app-triggered conversation summaries only work on Opus 5 and newer, so we'd have to upgrade our Opus 4.6 agent on Google Cloud first. True?**

Not true. On-demand compaction, the beta feature where your application sends the `compaction` parameter through the Messages API and receives a summary that replaces earlier messages, supports Claude Opus 4.6 on Google Cloud. The Opus coverage on Claude Models on Google Cloud (Anthropic managed and Google managed alike) and on Microsoft Foundry (hosted on Anthropic) spans six models: Claude Opus 4.6, Claude Opus 4.7, Claude Opus 4.8, Claude Opus 5, Claude Opus 5.5, and Claude Opus 5.6. Your agent can stay on Claude Opus 4.6. Add the `compact-2026-09-04` beta header and put this in the request body:

```json
"compaction": {"type": "summarize"}
```